A freelance developer has signed an agreement covering a fix to an Anthropic plugin, and she worries that she has committed herself to answering bug reports about it for years. She has paid clients and little spare time.

Section 6 (Support and Warranties) of the Individual Contributor License Agreement v2.2 for Anthropic's Claude for Financial Advisors project settles this. It says "You are not expected to provide support for Your Contributions, except to the extent You desire to provide support." A Contribution is an original work of authorship that she intentionally submits to Anthropic, PBC for inclusion in, or documentation of, its products.

The agreement leaves her three choices: she may provide support for free, charge a fee for it, or provide none. The project's README separately describes the plugin as not actively maintained and not accepting contributions.